**I run a few social accounts, and as far as I can tell the iHatePosting plugin for Claude does more than queue up posts. Have I got that right?**

Yes. Scheduling posts is one of four uses named in the Claude marketplace listing for iHatePosting. The other three are managing integrations, uploading media, and tracking analytics. All four concern social media and go through the iHatePosting CLI, the command-line tool that this plugin is a skill for. Someone running several accounts could therefore turn to it for uploading a post's media and for tracking analytics, in addition to setting the schedule. Parag Hasmukhbhai Gajera made the plugin, and its listing says these tasks extend across 15 platforms.